**An object schema as the template for an email record**

An object schema sent through Claude structured outputs fixes the keys of the reply. With string properties `name`, `email` and `plan_interest`, a boolean `demo_requested`, all four required and `additionalProperties` false, a prompt asking Claude Opus 5.6 (`claude-opus-5-6`) to extract the key information from an email returns JSON with exactly those keys.

```json
{
  "type": "object",
  "properties": {
    "name": {"type": "string"},
    "email": {"type": "string"},
    "plan_interest": {"type": "string"},
    "demo_requested": {"type": "boolean"}
  },
  "required": ["name", "email", "plan_interest", "demo_requested"],
  "additionalProperties": false
}
```